**Q: Watching the `start.sh` terminal in the OpenShell quickstart, I got `stream disconnected; reconnecting` shortly after the session began. What does a normal run look like?**

One such warning about ten seconds in is part of a healthy run of the NVIDIA OpenShell quickstart for Claude Managed Agents. OpenShell reloads its settings about ten seconds after each start and closes open connections. Its log records this as `DENIED api.anthropic.com:443 [reason:L7 tunnel closed ... because policy changed ...]`, which is not a refusal.

Otherwise, the terminal prints a line ending in `(creating)`, then one `dispatched tool` line per tool call. About a minute after the tool calls stop, the worker prints `session idle after end_turn; stopping`, and `on-work.sh`, the script run for each work item, stops the sandbox.